Claude in Chrome is Claude's browser extension. It comes with permissions and with admin controls, so a Claude Enterprise administrator has settings to review when the organization adopts it. Anthropic provides guidance for Claude in Chrome on setup, permissions, admin controls, safety best practices and troubleshooting, along with a video walkthrough of the extension that can be shared with a team.